**Q: Claude needs to write to the project folder, but that includes `.git`. How should our launcher's sandbox handle it on macOS?**

In the `sandbox-exec` profile of your corporate launcher for Claude Desktop on 3P, block commands from writing `.git/config` and `.git/hooks`, and block them from moving `.git`. Claude Code's own sandbox does the same thing, and it denies additional paths there too. Write these rules as patterns instead of naming one full path.

Some Git operations stop working once the rules are in place. Any command that runs `git init`, `git clone`, `git remote add`, or `git worktree add` will fail inside the sandbox, so tell your users to expect that.